Ngozi is helping with the next release of the Claude Agent SDK for Python and owns only a Linux machine. She has been messaging teammates to borrow a Mac and a Windows laptop, because the local script `scripts/build_wheel.py` downloads the Claude Code CLI for the platform it runs on.

For a release, no borrowed hardware is needed. The GitHub Actions workflow in `.github/workflows/publish.yml` builds platform-specific wheels (installable package files) for macOS, Linux and Windows. Each wheel bundles the Claude Code CLI version given in the workflow's `claude_code_version` input. The workflow also builds a source distribution and publishes all of these artifacts to PyPI. Ngozi's part is to trigger the workflow manually from the Actions tab and supply the `version` and `claude_code_version` inputs.